**Same scan, different Claude models, different coordinate scales**

*Curious thing: I moved from a standard-tier Claude model to a high-resolution-tier one, and now my rescaling step breaks the boxes on 1075×1520 scans. Why would that be?*

Resizing depends on the model's resolution tier, which sets its image limits. Your scan costs 2,145 visual tokens (`39 × 55` patches of 28×28 pixels). A standard-tier model has a 1,568-token budget and shrinks the scan to 924×1307. A high-resolution-tier model has 4,784 tokens available, so it leaves the scan at full size and its coordinates apply straight to the 1075×1520 original. Rescaling from 924×1307 is now wrong for these images. Make your code use the edge and token limits of whichever tier the model is on.